Diego, a DevOps engineer, already has Claude Code tidying code automatically after each edit. Three problems remain on his list: a push straight to main, Claude finishing before a required condition is met, and lost detail after long conversations are condensed.

All three fit Claude Code hooks, deterministic code that runs at fixed points in the loop and reaches well past auto-formatting.

For the push, a PreToolUse hook guards tool calls. It fires before the call and can return `permissionDecision: "deny"` to stop it.

For the early finish, a Stop hook gates the end of the turn. It fires when Claude wants to end, and exiting with code 2 tells Claude it is not done. Exit code 1 does not block.

For the lost detail, a SessionStart hook with the `compact` matcher runs right after compaction, and what it prints returns to context.